**Incident write-up (illustrative): an agent lost its OAuth-protected tools when a token expired**

**Setup.** A team running self-hosted Claude Managed Agents connected an agent to a Model Context Protocol (MCP) server, a service that gives agents tools for another system, at `mcp.example.com`. That server used OAuth, and its token endpoint was at `auth.example.com`. The self-hosted server connects from inside the team's network, with no MCP tunnel, and only to hosts on an allowlist that begins empty. The settings file contained:

```yaml
mcp:
  allowed_hostnames:
    - mcp.example.com
    - example.com
```

**What worked.** The tokens were saved in an `mcp_oauth` vault credential. The server refuses such a credential unless it has an encryption key or a secret manager, but this was a Kubernetes install, which sets the encryption key (as the Docker Compose install does).

**What failed.** When the access token expired, the agent lost access to the MCP server.

**Cause.** Refreshing the access token requires the token endpoint's exact hostname in `mcp.allowed_hostnames`. The engineer had assumed that `example.com` would include `auth.example.com`. A listed hostname doesn't cover its subdomains, so the server couldn't refresh the token.

**Fix.** The team edited the existing `mcp` section instead of adding a second one, replaced the parent domain with the exact name, and applied the change:

```yaml
mcp:
  allowed_hostnames:
    - mcp.example.com
    - auth.example.com
```

**Follow-up.** Requests for a new OAuth MCP server now list both the MCP server's hostname and the token endpoint's hostname.